# Self-test: Claude model prices and capabilities

Answer each question before reading the explanation. MTok means one million tokens.

**1. A job on Claude Sonnet 5.6 is moved to Claude Opus 5.6 with identical token counts. What happens to the bill?**
It doubles. Sonnet 5.6 charges $2 per input MTok and $10 per output MTok, while Opus 5.6 charges $4 and $20.

**2. How much do 250,000 output tokens cost on Claude Fable 5.2?**
$10. Fable 5.2 output is $40 per MTok, and this is a quarter of a million tokens. The same count of input tokens, at $8 per MTok, would be $2.

**3. Can you state the exact cost of one input MTok on Claude Haiku 5.5?**
Only a minimum. Haiku 5.5 is listed from $0.10 per input MTok and from $0.50 per output MTok, and both are starting prices.

**4. An app sends screenshots with Spanish text and needs tool use. Which current models qualify?**
All four. Fable 5.2, Opus 5.6, Sonnet 5.6 and Haiku 5.5 each accept text and images, have multilingual capabilities and support tool use.

**5. What form of output do these four models produce?**
Text. Images are accepted as input.

**6. What justifies paying for Claude Fable 5.2 (`claude-fable-5-2`)?**
It is the most capable Claude model. Choose it for demanding reasoning and long-horizon agentic work, or after evals on Claude Opus 5.6 at higher effort still miss the mark. If your organization uses zero data retention, check the data retention requirements first.